Priyanka runs IT at a mid-sized accounting firm and is rolling out Claude inside Office for her staff. She knows that a tenant administrator has to approve something in Azure first, and she wants the right links without assembling them by hand.

The claude-for-msft-365-install plugin, in the GitHub repository anthropics/financial-services, has a command for this. It supplies Azure admin consent URLs, meaning links that an administrator opens to approve the Claude Office add-in for the whole tenant. The approval is one-time, and the command covers two cases: Entra SSO (single sign-on) and Outlook's access to Microsoft Graph.

She installs the plugin:

```bash
claude plugin marketplace add anthropics/financial-services
claude plugin install claude-for-msft-365-install@claude-for-financial-services
```

Inside the session, she runs `/claude-for-msft-365-install:consent` to get the URLs.